The Theme examples plugin, from Anthropic's `claude-plugins-official` repository, is an example of what a plugin can do with the backdrop of the Claude Code desktop window. It is meant to be read, copied and changed. Anyone who has an earlier copy installed under the name `desktop-themes` should turn that copy off first, because both ask for the same two command names. Themes chosen in `desktop-themes` do not carry over to Theme examples.